**Where to link a work account in Claude Desktop**

A new caseworker hears that Claude can now search her Outlook mail and SharePoint files, but she can't tell where to turn it on.

What she needs is the Microsoft 365 connector in Claude for Government. After an administrator saves the **Microsoft 365** card on the Config page, an entry named **Microsoft 365** shows up in each member's Claude Desktop under **Plugins > Connectors**. On earlier versions of the app, the place to look is **Customize > Connectors**. She selects **Connect** and signs in with her Microsoft work account.

The sign-in screen depends on her device. If it meets the brokered sign-in requirements, which include being joined or registered to Entra ID, the operating system's account picker opens. On any other device, sign-in opens in the default browser. The saved card reaches her app the next time it starts or she signs in to Claude for Government.